**Q: What does an srt-proxy decider actually receive for each request, and what answers can it give?**

For each request, `srt-proxy` from Anthropic Sandbox Runtime sends the decider (the external process that holds the policy) a `req` frame and waits for a `verdict` whose `action` is `allow`, `deny` or `need_body`. Ids start at 1 and strictly increase.

```json
{
  "t": "req",
  "id": 7,
  "method": "POST",
  "host": "api.example.com",
  "port": 443,
  "hostHeader": "api.example.com",
  "sni": "api.example.com",
  "path": "/v1/things",
  "query": "limit=10",
  "headers": { "content-type": ["application/json"], "accept": ["*/*"] }
}
```

`host` and `port` are the CONNECT target, or the absolute URI's on the plain path, in canonical form: lower-case with no trailing dot. `hostHeader` appears when the client sent it. `headers` maps each lower-case name to its values in order, with `Host` kept apart.